**Which session can use a checkpoint UUID**

Restoring files after an agent run has ended takes two saved values: the user message UUID that marks the restore point, and the ID of the session in which that message was sent. Both are needed because of the same-session limitation of file checkpointing in the Claude Agent SDK, which binds every checkpoint to the session that produced it. In Python, the saved ID goes into the `resume` option, and checkpointing is enabled again on the resumed session:

```python
ClaudeAgentOptions(enable_file_checkpointing=True, resume=session_id)
```